**Q: I generate a random password with openssl and hand it to `aws rds create-db-instance` through a shell variable when setting up Claude apps gateway. It's a variable, so it stays hidden, right?**

It doesn't. The AWS example generates the password like this:

```bash
PGPASS="$(openssl rand -hex 24)"
```

It then passes `--master-user-password "$PGPASS"` when it creates the gateway's Amazon RDS instance. The password ends up as a literal argument, and while the command runs it is visible in the process table and in audit or EDR (endpoint detection and response) logs.

On a host that is shared or monitored, keep it off the command line. Put the password in a file with `0600` permissions and supply it through the AWS CLI's `--cli-input-json` option instead.